Asking a user to let your app keep its access without signing in again is something the Sign in with Claude (beta) approval page does when the app requests a refresh token. Two changes produce that request. On the app's **Permissions** tab, switch on **Offline access**, and in the Step 1 authorization request, include `offline_access` among the scopes. The `scope` value can then read:

```
openid email offline_access
```